**Q: I edited the trust policy on the AWS role we federated with Claude Tag and assumed it would apply right away, but Claude kept calling AWS. Also, several threads show up under a single CloudTrail session. Is something broken?**

Both observations are expected. With Claude Tag's federated agent access, AWS credentials are reused for up to an hour for the same agent, so requests from several threads can appear under one CloudTrail session. A trust policy change doesn't affect credentials that Claude already holds.

Claude signs in again when those credentials are about to expire, or within about five minutes if AWS keeps answering its requests with 403.